Having just picked up a company's quarterly results, a sector analyst asks whether he must also produce a spreadsheet model, as he did when first launching coverage. The earnings-analysis skill in Anthropic's anthropics/financial-services repository says he need not. For an earnings update, the DOCX report is the primary deliverable and a full XLS file is optional, whereas initiation reports require one. Step 14 of the workflow applies on a condition: if a full financial model already exists for the company from initiation, it is updated with three things. These are the actual results for the quarter, revised estimates for future quarters, and updated valuation. Because this analyst built a model at initiation, Step 14 is relevant to him, though it remains an optional step alongside the required report.